Comparing design options in the Claude for Manufacturing plugin from Anthropic does not depend on having run `design-space-explore` first. Without that skill's variant manifest, a document or the conversation supplies the matrix of criteria, weights and options. An engineer may also author a manifest by hand and mark it `cad_backend: none`, and the contract file `shared/contracts/variant-manifest.md` gives it full standing as a valid and complete input, with no fallback status. The skill that accepts all of these routes is `trade-study-report`.